**Q: Where does the investigation memo file end up?**

For the employment-legal plugin in Anthropic's claude-for-legal repository, the internal-investigation skill tells Claude to write the draft here:

```
~/.claude/plugins/config/claude-for-legal/employment-legal/investigation-[slug]/memo.md
```

The `[slug]` part is a placeholder in the name of the investigation's folder, and the file itself is `memo.md`. The skill warns that every file it creates, memo drafts included, inherits the privilege and confidentiality status of the underlying investigation. It also cautions that distribution beyond the privilege circle can waive privilege over the entire investigation.